Copying a `networking` block from a cloud environment into one whose tools run in your own container does not restrict anything in Claude Managed Agents (beta). Egress there is under your control, and the block has no application. Expect other differences too: memory stores, as well as `file` and `github_repository` mounts, do not behave as they do in Anthropic's containers. These are properties of an environment created with `config: {type: "self_hosted"}`.